**Q: Diagnosis codes vs. what the policy covers: how does the Prior Authorization Review skill compare them?**

With a plain set comparison. Step 7, the Code Alignment Check, in the Intake & Assessment subskill of the anthropics/healthcare skill takes the ICD-10 diagnosis codes submitted with the request and the covered codes from the policy details retrieved earlier, `lcd_details['covered_icd10_codes']`. Codes that appear in both sets are covered. Submitted codes absent from the policy's list are non-covered.

```python
submitted_codes = icd10_codes
policy_covered_codes = lcd_details['covered_icd10_codes']

# Simple set comparison
covered = set(submitted_codes) & set(policy_covered_codes)
non_covered = set(submitted_codes) - set(policy_covered_codes)
```

The ICD-10 details come from Step 2 and the policy codes from Step 4.